**Q: Two credentials are floating around in my self-hosted Managed Agents setup, an environment key and a work secret. Which goes where?**

In Claude Managed Agents, the environment key (`ANTHROPIC_ENVIRONMENT_KEY`) opens every session in the environment, so it stays with the orchestrator that polls the queue and never enters a per-session container.

The work secret is scoped to one session. Take it from `work.secret` on the claimed item and inject it as `ANTHROPIC_WORK_SECRET`. The worker inside authenticates with it, including for memory stores. Hand it only to the sandbox serving that session, and keep it out of logs.

Running on the secret alone requires `ant` CLI 1.32.0, Python SDK 1.5.0, TypeScript SDK 0.125.0 or Go SDK 1.72.0, or later.